**Q: I came across Claude for Manufacturing in Anthropic's plugin repo. I assume it's a supported product that needs to be wired into our systems before it does anything?**

Neither is the case. Claude for Manufacturing is a plugin in the anthropics/claude-plugins-official GitHub repository, and its README calls it a reference implementation: not actively maintained or monitored, not accepting contributions, and provided as is, without warranty. Issues and pull requests may get no response.

It holds twelve skills for plant work, including quoting make-to-order jobs, writing nonconformances and 8Ds, diagnosing breakdowns and reporting the morning numbers. According to the README, eleven of the twelve work with no connectors. Scheduled exports are the designed path, and a folder of CSVs is enough to run them. Connectors make the data fresher but are not mandatory.